Mei, an Enterprise administrator, wants to retire a model across her company. One sales channel in Slack is still set to start on it, and she worries that Claude will go silent there.

On the Enterprise plan, turning a model off for the whole organization on the **Models** page carries over to Claude Tag. The model disappears from the lists in Slack, and Claude declines requests to switch to it.

The sales channel keeps working. When the model named in a scope's **Model** setting is turned off (a scope being a channel, a workspace, or the organization), Claude still starts sessions there on a fallback model that remains on. Claude declines only when every fallback is off too. To learn which model stepped in, Mei reads the footer of the first reply, which names the model that served it.